**Letting a person's plugins back into a guarded event**

An organization that wants user-tier plugins in Claude Code to handle an event its security default would route around them needs a plugin of its own in the `prepend` tier, placed higher than the guard. From there, the hook calls `next.to(e, "user")`, and the guard becomes a peer beneath that hook and does not run. The same call from a seat lower down has no effect, since the floor already set at `append` prevails. The guard in question is the built-in sec-default mod.